Mixed, one-way and shared audio each have their own callback when an app uses a virtual speaker with the Zoom Video SDK for Windows. Mixed audio arrives in `onVirtualSpeakerMixedAudioReceived` and shared audio in `onVirtualSpeakerSharedAudioReceived`, both with a single `AudioRawData*` argument holding the raw audio. One-way audio arrives in `onVirtualSpeakerOneWayAudioReceived`, which adds a user pointer of type `IZoomVideoSDKUser*`. The partner-built Zoom plugin in anthropics/knowledge-work-plugins documents the three under `IZoomVideoSDKVirtualAudioSpeaker`.

```cpp
// The one IZoomVideoSDKVirtualAudioSpeaker callback that passes a user
virtual void onVirtualSpeakerOneWayAudioReceived(AudioRawData* data_,
                                                IZoomVideoSDKUser* pUser) = 0;
```